**Our developers use Claude Code through Claude Enterprise. I was told our existing Legacy ZDR agreement handles that automatically. Can someone confirm?**

That's mistaken. Legacy zero data retention (Legacy ZDR) does not cover Claude Code on Claude Enterprise. It covers Claude Code used with API keys from a Commercial organization, which is a different setup.

Claude Code on Claude Enterprise has a ZDR offering of its own, distinct from Legacy ZDR, and two conditions apply. First, only qualified accounts on Claude Enterprise can get it. Second, it requires separate enablement by Anthropic, so an existing Legacy ZDR arrangement doesn't turn it on. The details are in the Claude Code ZDR documentation at https://code.claude.com/docs/en/zero-data-retention, which applies to Claude Enterprise organizations only.